The integration-management skill in Anthropic's corporate-legal plugin does not read contracts in real time during status reporting. At report time it reads the post-closing integration tracker (`integration-tracker.yaml`), not the contracts themselves. The contract status shown in a report produced with `--report` is therefore whatever the attorney has updated in the tracker.